An inspector on a self-managed seat tier in Claude for Government cannot send messages, although her personal 5-hour and 7-day windows have room. A colleague suggests waiting a few hours, and she wants to know who can actually fix it.

On a self-managed seat tier, the organization also draws from a shared credit balance, and a tenant administrator may have set a spend cap. When the balance is spent or the cap is reached, her step is the same: tell the organization owner.

The fix differs by cause. A spent credit balance is resolved by Anthropic adding credits to the account. A reached spend cap clears in one of two ways: the cap resets, or a tenant administrator raises it.